**The disabled-organization message keeps returning**

When Claude Code repeats its disabled-organization message even though you unset the key in your shell, look in any `.env` file you load and in the `env` block of your Claude Code settings files, and delete the key there. A lasting fix also covers shell startup files: `~/.profile`, `~/.bashrc` or `~/.zshrc` may contain an `export ANTHROPIC_API_KEY=...` line. Windows users check their User environment variables and the PowerShell profile at `$PROFILE`. In each place, the entry to remove is `ANTHROPIC_API_KEY`.